**Q: I've worked in market making for years. I assumed Anthropic's pitch to high-frequency firms would be putting Claude agents directly into the fast trading path. Is that what "The AI Investment Firm" recommends?**

It recommends the opposite. In its entry for market making and high-frequency trading firms, Anthropic's guide states: "Agents stay out of the latency-critical path." The starting points it gives these firms for Claude are engineering, incident investigation and post-trade analysis. The distinctive process it names is forensics over logs and tick data. So the work the guide assigns to Claude at such a firm is engineering, investigation and analysis, and the part of the system where latency is critical is left without agents.